**We manage Claude Desktop on 3P through the Enterprise Admin Console, and our developers sign in from Claude Code. Is there any catch to deploying `DISABLE_AUTOUPDATER` in managed settings?**

There is a significant one. `DISABLE_AUTOUPDATER` set to `1` in Claude Code's managed settings stops plugin updates in local Code sessions of Claude Desktop on third-party (3P). In your setup, though, those managed settings cause Claude Code in the terminal and in VS Code to disregard your console settings on that device.

Use a Claude Desktop key instead: `disableAutoUpdates` or `disableNonessentialTelemetry` set to `true`, or `userPluginMarketplacesEnabled` set to `false`. Each has a side effect, such as stopping the app's own updates. Alternatively, follow the "Keep managed settings beside the console" procedure.